Concentration limits, minimum holdings and identifier formats constrain what analytics platforms accept, and a household's real positions may simply not fit. A rejected save is therefore reported in Portfolio Review with the platform's reason, and the analytics are skipped while the portfolio system's own performance and drift data stay. Dropping, merging, reweighting or using an unnamed proxy to force acceptance is ruled out. The platform's limits are not restated, because the platform enforces and changes them and a copy can only drift toward being wrong. These are terms of the `/pre-meeting` skill in Anthropic's Claude for Financial Advisors plugin.